Suppose a model picker should list only the Claude models that accept the code execution tool. As of October 6, 2026, the place to look in a `GET /v1/models` or `GET /v1/models/{model_id}` response was `capabilities.server_tools.code_execution`. Filtering on the shorter path `capabilities.code_execution` would test something else: whether code can call the request's other tools. Web search acceptance was reported in the same addition to the Models API, `capabilities.server_tools`.